A team changes its model ID to `claude-sonnet-5-6` and pays the same price per token as before. Requests that leave effort unset now run at `medium` where they used to run at `high`; effort is the parameter governing how much the model thinks. Turning thinking off is no longer possible, and changing an earlier conversation turn produces an error by default. These are the main differences that a Messages API project meets when it moves to Claude Sonnet 5.6 from Claude Sonnet 5.5, whose ID is `claude-sonnet-5-5`.